**`input_transformations`: what to rely on for drop evidence**

`input_transformations` is a field in the Claude API response body, returned when the request sends the beta `thinking-binding-controls-2026-08-01`. Under preserved thinking, the API checks each replayed `thinking` block and may drop it, and this field is the contract for reporting such drops. A separate diagnosis header exists, but it is unpublished and arrives on a best-effort basis. A drop listed in the body counts as a drop even when no diagnosis header accompanied the response.